**Confirming who sent an authorization code**

Sofia writes a desktop client that signs in to many Model Context Protocol (MCP) servers, each with its own authorization server. When a sign-in returns a code, her app redeems it without checking who sent it.

The 2026-07-28 revision of the MCP specification set rules for this in SEP-2468, built on `iss`, the parameter from RFC 9207 that names the issuer of an authorization response. Authorization servers SHOULD include `iss`. MCP clients have three duties:

1. If `iss` is present, they MUST validate it against the recorded issuer before redeeming the authorization code.
2. If `iss` is absent and the authorization server advertises support for it, they MUST reject the response.
3. They MUST NOT use authorization server metadata whose `issuer` differs from the issuer identifier used to look it up.

Sofia records the issuer before each sign-in and adds all three checks.